Applying, enrolling and opting out each target a named program when a company sets up to offer Enterprise Frontier Safeguards (EFS) to its own customers on Amazon Bedrock. The company applies to the platform program and later enrolls with `--opt-in enabled`; that program's identifier is `anthropic-efs-platform`. It sets account-level EFS and Enterprise Data Controls to `--opt-in disabled`; their identifiers are `anthropic-efs` and `anthropic-edc`. Because switching those two off could end zero data retention as well, the company shouldn't pick an account that has it. All three identifiers are passed in the AWS CLI's `--program-identifier` option.